**How to keep a 5-minute Claude prompt cache warm with cURL**

A keep-alive request, also called a pre-warming request, refreshes the lifetime of a prompt cache entry on the Claude API while a conversation is idle. It returns no output and costs little more than the cache read.

1. Save each request body as you send it, here in `last_request.json`.
2. Set `max_tokens` to 0 and remove `stream` if it was set, because a `max_tokens: 0` request cannot stream. Every byte of the cached prefix (the unchanged beginning of the request) must stay as it was.
3. Replay the headers along with the body. If the original request carried an `anthropic-beta` header, include it, or the beta-gated fields in the body are rejected.
4. Send the first keep-alive within 4 minutes of the previous request's start, then one every 4 minutes until the next turn arrives or the session ends.

```bash
# Add the original anthropic-beta header too, if there was one.
jq '.max_tokens = 0 | del(.stream)' last_request.json | \
  curl https://api.anthropic.com/v1/messages \
    -H "x-api-key: $ANTHROPIC_API_KEY" \
    -H "anthropic-version: 2026-10-21" \
    -H "content-type: application/json" \
    --data-binary @-
```

Start the timer when the request starts, since the 5-minute lifetime runs from that moment. A late keep-alive rescues nothing: once the entry has expired, the next request of any kind re-writes the prefix at the cache write price.

Check which request you saved before replaying it. A compaction request from compaction on demand carries the top-level `compaction` parameter, and the API rejects `max_tokens: 0` in combination with that parameter, so such a request cannot serve as the keep-alive.